Finding out exactly which agent a Claude Managed Agents deployment runs means reading both an identifier and a version, since the reference is resolved to a concrete version. The identifier comes back as the String `id` and the version as the Number `version`. Both are nested under the read-only `agent` attribute of `anthropic_beta_deployment`, the deployment data source in the public beta Anthropic Terraform provider.

```hcl
output "agent_version" {
  value = data.anthropic_beta_deployment.example.agent.version
}
```